**The Quality Register Record in claude-for-manufacturing**

The claude-for-manufacturing plugin, in Anthropic's claude-plugins-official GitHub repository, connects its skills through handoff contracts. Each contract is a file that defines the shape one skill emits and another consumes. One of them, the quality register record, stands at contract version 1 and describes a single row of the Quality Register.

Two skills produce the row. `ncr-writeup`, which writes the NCR (nonconformance report), creates the row, updates it, and closes it on the user's word. `root-cause-capa`, which drafts the 8D investigation, adds the investigation fields. The consumer is the Quality Register dashboard, which is rebuilt from every row on each run that writes one. The record serves two of the plugin's chains: chain 2, which runs from inspection to CAPA (corrective and preventive action), and chain 5, which runs from a supplier escape to an alternate source.

The record solves a problem of visibility. Any single run knows only the NCR in front of it, but a register of open corrective actions needs all the others as well. Each NCR run and each 8D run therefore leaves a row behind in the register's own database, and the page is built from the full set.

The plugin already has an NCR contract, `ncr.md`, which is the handoff from `ncr-writeup` to `root-cause-capa`. The register row is defined in a contract of its own so that `ncr.md` stays stable. The row copies the few NCR fields that the register displays and adds the fields that only a register needs.